**A private question before Claude touches your tools**

Before Claude first uses your calendar, email or another tool from your claude.ai account for a task in a Slack channel, it puts a question in the thread that is hidden from everyone but you. You answer with **Allow**, **Allow with review** or **Don't allow**. This is the approval prompt Claude Tag shows for personal connectors.